Every install of a Claude Enterprise MCP tunnel has to be covered when the engineer works out which certificate authorities (CAs) are in use after a leak. Being stopped doesn't exempt an install, and neither does sharing a cluster or host with another. An added host uses its first host's CA. For each install, the engineer selects its own name and cluster context on Helm, or its own deployment directory on Docker Compose, and prints the CA fingerprint.